**My deploy script POSTs to `/v1/skills` every time we change our report-formatting skill. I thought that was how you push an update?**

That call is CreateSkill, which makes a new skill. To add a revision to a skill that already exists, the Claude Skills API has a separate operation, CreateVersion, addressed by the skill's ID:

```http
POST /v1/skills                        # CreateSkill: a new skill
POST /v1/skills/{skill_id}/versions    # CreateVersion: a new version of that skill
```

Call the first when the skill doesn't exist yet. For later changes, point the script at the second path with your `skill_id`. You can check the result with ListVersions, `GET /v1/skills/{skill_id}/versions`. These requests need `anthropic-version` and an API key, but no beta header, as the Skills API is out of beta.